On paper, a travel-planning chatbot looked cheap. Its developer measured one typical request to the Claude API, multiplied by current prices and by monthly traffic, and arrived at a figure far below what the company was actually charged last month.

Comparing an estimated baseline with any known monthly bill is a standard sanity check in a Claude API cost audit, and here it caught a problem. When the two diverge, the usual cause is multi-turn history growth that a single-turn estimate missed. The tenth exchange of a trip-planning conversation carries far more history than the first.

The developer should redo the estimate for whole conversations. If the app logs the `usage` object from its responses, those can be rolled up per completed task instead of per request, pricing regular input, cache writes, cache reads and output each at its own rate from Anthropic's Pricing page.